When `model_binding_mismatch` shows up in a Claude API integration that uses preserved thinking, the place to search is the code that selects models. The result means a model received `thinking` blocks it cannot read, so a single conversation has been sent to more than one model. Two sources account for the usual cases: logic that picks a model ID separately for each turn, and fallback or router code. Searching the history store for edits will not explain it, since the mismatch comes from the model check and not from a change to earlier messages.